The day after a Slack reshuffle at an aquarium-supply wholesaler, the sales team notices that Claude has lost the instructions they had carefully written for their channel. A developer had repointed an existing Terraform resource at that channel, which was already running Claude.

Editing `slack` on `anthropic_beta_claude_tag_slack_channel` replaces the resource. When the new channel is already set up in Claude Tag, the apply clears settings just as any first apply does. Each of `enabled`, `instructions`, `model`, `environment_id` and `guest_policy` that the block omits is cleared, the channel inherits that setting, and the stored value can't be recovered. `ignore_changes` has no effect on a first apply.

To avoid this, read the destination channel with its data source beforehand and declare in `settings` each value worth keeping. The plan warns about clearing but doesn't list stored values. The Claude Tag API is a beta for Claude Enterprise organizations.